**Reference: choosing the right signal to learn that something happened on the Claude Platform**

Different kinds of change surface through different channels. Four of them are described here by the question each one answers.

**"Did an environment or memory store change state?"** Claude Managed Agents webhooks cover both lifecycles as of July 22, 2026. Environments have four `environment.*` event types, and memory stores have three `memory_store.*` event types. An application can react to these events without polling.

**"What is this subagent writing right now?"** Open the Claude Managed Agents session thread stream, `GET /v1/sessions/{session_id}/threads/{thread_id}/stream`, and opt in to event deltas, which are previews of text still being generated. The opt-in is the `event_deltas[]` query parameter, identical to the one on the session-level stream `GET /v1/sessions/{session_id}/events/stream`. Previews on a connection are limited to the thread that the connection reads, so a dashboard showing live text from two subagent threads opens two connections.

**"When does this key stop working?"** API keys and Admin API keys can be created with an expiration. For a key whose lifetime is 7 days or longer, its creator receives an email from Anthropic before it expires. For a programmatic view, read the `expires_at` field that the Admin API returns for each key in List API Keys.

**"Was content preserved, and why?"** Access Transparency records CMEK content preservation as `cmek_preserve` events. Among the preservation reason codes are `csae_report` and `policy_violation_investigation`. The event is written regardless of what initiated the preservation, which may be an automated safety pipeline or a human reviewer.